Eligible customers' Claude traffic shouldn't enter a zero data retention (ZDR) AWS account on Amazon Bedrock just because the program status reads `enabled`. That status means the account has opted in, and three tasks remain: checking the models, changing the retention mode to `none` where the checks allow it, and getting the Anthropic account team to confirm that ZDR is on. Moving the traffic comes after all three. The status that starts this stretch of work is the result of opting in to the program `anthropic-zdr-platform`.